Anyone on the internet can send requests to the public URL where Nnamdi's meeting-analytics service receives Zoom events. He needs a way to confirm that a given request came from Zoom.

The RTMS (Real-Time Media Streams) bot example in the partner-built Zoom plugin for Claude checks a signature. It joins `v0`, the request timestamp and the JSON-stringified body into one message, computes an HMAC-SHA256 hex digest of it with the webhook secret token, and prefixes the result with `v0=`. That value is compared with the received signature using `crypto.timingSafeEqual`.

```javascript
function verifyWebhookSignature(body, signature, timestamp) {
    const message = `v0:${timestamp}:${JSON.stringify(body)}`;
    const hmac = crypto.createHmac('sha256', WEBHOOK_SECRET_TOKEN);
    const computed = 'v0=' + hmac.update(message).digest('hex');
    return crypto.timingSafeEqual(
        Buffer.from(signature),
        Buffer.from(computed)
    );
}
```

The signature comes from the `x-zm-signature` header and the timestamp from `x-zm-request-timestamp`.